The `smb-onboard` skill in Anthropic's Small Business plugin treats the accounting ledger as the first place to find a business's locale. Once the first ledger connector is live, Claude is to read the organisation record before the prove-value recipe (the first real onboarding run) starts. From that record it fills the owner profile's three locale fields, country, currency and financial year end, without asking the owner, and takes what the connector exposes.